`hiring_decision.md`, the sample report in the claude-cookbooks chief of staff agent example, follows its GO/PAUSE/ABORT decision framework with three closing parts. First come "Expected Outcomes by Quarter", covering Q3 2024, Q4 2024 and Q1 2025 for the fictional TechStart Inc. Next is "Immediate Action Items", grouped under "This Week", "Next Week" and "Within 30 Days". The report ends its body with "Key Takeaways for Leadership", a numbered list of seven points.